Eighty conversations have gone through a warehouse-scheduling agent this month, and its developer wants the recurring lessons in them added to the agent's saved notes. She wonders what she must hand over to get that done.

On Claude Managed Agents, a dream does this work. Dreams are in research preview on the Claude API, and each one is an asynchronous job with two inputs. The first is a memory store that already exists, meaning the notes the agent has written while working. Claude verifies that store, removes its duplicates and reorganizes it. The second is a set of 1 to 100 sessions, whose past transcripts Claude mines for patterns and insights to fold into the output. Her eighty sessions fall within the limit of 100, so a single dream can take them all, listed under `session_ids` beside the store's `memory_store_id`.